Priya, a graduate student in geology, is nearly out of storage. Her downloads folder is a jumble, many field photos exist in several copies, and she cannot locate the papers she saved about one volcano. She wants to know which everyday requests Claude could act on.

The Desktop Steward plugin in the Claude marketplace includes a component named `desktop-steward`, whose purpose is working with files and paperwork on the user's computer through Desktop Steward. Its description says when to use it: when the user asks to tidy or sort a folder, find duplicate photos, free disk space, or find documents by topic, among other tasks. Priya's troubles match four of those cases. She can ask for the downloads folder to be sorted, the repeated photos found, space freed, and the volcano papers located by subject. The plugin works with the free Desktop Steward app.